The create-viz skill in Anthropic's Data Analyst plugin (knowledge-work-plugins repository) ends its workflow with a step called "Save and Present". Claude is told to save the chart as a PNG file with a descriptive name, and charts are saved to the current directory. It then displays the chart, provides the code used so the user can modify it, and suggests variations such as a different chart type, a different grouping or a zoomed time range.